# Briefing: fixed numbers in the Zoom plugin's RTMS examples

Several `@zoom/rtms` examples in the RTMS skill of the partner-built Zoom plugin depend on values written directly into the code. These values decide when work happens and how time is represented.

**Ten segments per sentiment call.** The sentiment example decodes each `client.onTranscriptData` buffer with `buffer.toString('utf8')` and holds the text back. When the array reaches 10 entries, the texts are joined with spaces and passed to the example's `analyzeSentiment` function. The result is logged and the array is cleared.

**500 ms before silence is added.** The audio recorder aims for continuous playback. In `client.onAudioData` it subtracts the previous timestamp from the current one, and a difference of 500 ms or more triggers filling. Anything shorter is left unfilled.

```javascript
if (gap >= 500) {
  const silentFrames = Math.floor(gap / MS_PER_FRAME);
  for (let i = 0; i < silentFrames; i++) {
    audioStream.write(generateSilentFrame(MS_PER_FRAME));
  }
}
```

The newly received buffer is written after those frames.

**16000, 2 and 20.** The recorder defines `SAMPLE_RATE = 16000`, `BYTES_PER_SAMPLE = 2` for 16-bit audio and `MS_PER_FRAME = 20`. Its `generateSilentFrame(durationMs)` function works out `SAMPLE_RATE * durationMs / 1000` samples and returns `Buffer.alloc(samples * BYTES_PER_SAMPLE)` as the silence.

**Two seconds per cue.** The multi-format transcript example measures VTT and SRT cue times from the first transcript segment's timestamp and sets `endTime = relative + 2000` for every cue. Its plain-text output does not use that offset. Each line there has the form `[${new Date(timestamp).toISOString()}] ${userName}: ${text}`, with an absolute ISO timestamp.